**Q: During the OAuth flow for my MCP server, the authorization server returns `invalid_target`. I registered the server as `http://localhost:3000`, which I assumed was enough since the path is just routing.**

The path matters. A Model Context Protocol (MCP) client sends a `resource` value to the authorization server to say which MCP server the token is for, and `invalid_target` is one error you might see when that value is rejected.

Register your MCP server's URL exactly as clients send it, including the path and any trailing slash. If clients send `http://localhost:3000/mcp`, register that string and not `http://localhost:3000`. Apply the same fix when the rejection of `resource` comes with a different error, because `invalid_target` isn't always the one returned.